**Ending a session's code on GKE without deleting the `/workspace` volume's owner**

Deleting the `sandbox` object on GKE takes the `/workspace` volume with it, so an operator of self-hosted Claude Managed Agents targets the pod alone. The pod isn't always named like its sandbox. The lookup therefore goes from the session label `anthropic.com/session-id` to the sandbox, and from there to the `agents.x-k8s.io/pod-name` annotation, with the sandbox's name as the fallback. With the session's agent paused, run:

```bash
SANDBOX=$(kubectl -n cma get sandboxes \
  -l anthropic.com/session-id=<session_id> \
  -o jsonpath='{.items[*].metadata.name}')
POD=$(kubectl -n cma get sandbox "${SANDBOX:?}" \
  -o jsonpath='{.metadata.annotations.agents\.x-k8s\.io/pod-name}')
kubectl -n cma delete pod "${POD:-${SANDBOX:?}}" --grace-period=1
```